**What `allow` does for a paused `agent.custom_tool_use`**

An `agent.custom_tool_use` event with `"evaluated_permission": "ask"` is a custom tool call paused for approval in Claude Managed Agents (beta `managed-agents-2026-04-01`). Answering it with `allow` permits the call but does not execute the tool. The client still runs the tool and sends back a `user.custom_tool_result` event. Both bodies below are POSTed to `/v1/sessions/$SESSION_ID/events`, with the tool run in between.

```json
{"events": [{"type": "user.tool_confirmation", "tool_use_id": "sevt_abc123", "result": "allow"}]}
```

```json
{"events": [{"type": "user.custom_tool_result", "custom_tool_use_id": "sevt_abc123", "content": [{"type": "text", "text": "No linting errors found."}]}]}
```